**Two sources for `review-crew / people`: GitHub Actions and the hard gate**

In enforce mode, the pull request review crew (`pr-review-crew` in anthropics/claude-quickstarts) relies on a required check, `review-crew / people`. The standard setup requires it in branch protection or a ruleset on the default branch with GitHub Actions as its source. The hard gate, `gate.yml`, moves the check to your own GitHub App.

| | GitHub Actions as source | Hard gate |
| :- | :- | :- |
| Who answers in a merge queue | The queue job in `review.yml` | The queue job in `gate.yml`, using your App |
| How that job runs | Checks out only the default branch, holds no model key and runs none of the pull request's code | Runs after the queue job's run, from the default branch, so the App's key never reaches the queue's branch, which holds the pull request's code |
| A fork adds a job named after the check to a workflow in its own commits | The fork can pass the check, unless Actions settings hold its runs for approval | Stopped |

The queue job's rule is that the check passes on the queue's commit only when the pull request's own people check passed on the same head and was set by the same app. Otherwise it fails, and the queue drops the pull request with a reason. Forks always fail there, and so does a people check without the crew's own title. Nothing is set in observe mode.

Both setups need "Require branches to be up to date before merging". People are counted from GitHub's list of changed files, and a branch that is behind can merge changes missing from that list. The queue does not bring a branch up to date before that count.

Dependabot's pull requests and those from forks are skipped by the crew and never get the check from it, so they need an admin to merge or a ruleset exception for those authors.